**Worked example: from knee pain to a routine and a progress log**

Dana's doctor has recommended strengthening the muscles around a painful knee. Dana would rather have a single organized program than fragments from multiple websites, and opens the Claude desktop app on a Mac with the "Read and Write Apple Notes" desktop extension connected. That extension lets Claude read and write Apple Notes on the computer.

**The routine.** Dana asks Claude to research suitable exercises and save them as a note. Claude structures its findings into a routine and writes it to Apple Notes. The same approach serves physical therapy, general fitness, injury recovery and flexibility goals.

**The phone.** Dana's Apple Notes syncs over iCloud, so the note created on the Mac also appears on Dana's iPhone, ready for reference during a workout.

**The check.** Claude's research does not replace medical advice, so Dana shows the note to a physical therapist before doing any of the exercises.

**The log.** Dana then continues the conversation:

```text
Create an Excel spreadsheet to track this routine. Include columns for
date, each exercise with sets/reps, pain level before and after (1-10
scale), notes about how it felt, and any modifications I made. Add a
summary sheet that calculates weekly totals and shows progress trends
over time.
```

Claude can build this tracker as a follow-up to the routine. The log captures each session's date, sets and reps, before-and-after pain scores, notes and modifications, while the summary sheet gathers weekly totals and trends. Patterns become easy to spot, and Dana has a record of progress to share with the physical therapist.